The IAM action `RespondToAccountComplianceReviewCase` belongs to the Safety Cases API on Claude Platform on AWS, through which a team reviews messages that automated safety monitoring flagged. It maps to a single route:

```text
POST /v1/compliance/review/cases/{id}/respond
```

A principal holding it may respond to a Safety Case, and that response closes the case. Like the other Safety Cases actions, it is account-scoped and is granted with `Resource: "*"`.